The compliance officer at an architecture firm has a written policy on what staff may send to outside software. Designers use Claude in chat, the small IT group uses Claude Code, and office staff use Claude Cowork. He wants the policy applied before content arrives, not reviewed afterward.

Inference hooks, which Anthropic announced in beta for Claude Enterprise customers on August 5, 2026, lets a compliance team inspect and enforce policy on every prompt and every tool call response before they reach Claude. A tool call response is what a tool sends back after Claude calls it. The coverage spans Claude Enterprise surfaces including chat, Claude Code and Claude Cowork, so all three groups at the firm fall under it. The firm's data loss prevention (DLP) server makes the allow-or-block call on that content.